Quote generation is the task in Anthropic's car insurance chatbot example that relies on tool use. Claude asks appropriate questions to determine quote eligibility and adapts them based on what the customer answers. It next sends a request to use the quote generation API tool, including the necessary information collected from the user. Once the tool's response arrives, Claude synthesizes it into a natural reply and presents the quote to the customer.